The stop reason `model_context_window_exceeded` tells an application that Claude Sonnet 5.6 stopped because its response filled the context window. A stop reason is the value in a Messages API response that explains why generation ended. Code that was written for Claude Sonnet 4 and branches on stop reasons should gain a case for this value as part of the migration to Claude Sonnet 5.6.